# Reading raw startup errors from older Claude Code versions

Two startup failures in Claude Code once surfaced as low-level text and later gained explanatory messages. A log from an older installation can be matched to the current wording and repaired with the same steps.

## `ENOENT ... uv_cwd`

Before v2.1.239, launching `claude` from a working directory that had been deleted caused a crash. Stderr filled with minified bundle source and a raw `ENOENT ... uv_cwd` stack. The message that replaced it says that the current directory no longer exists. To recover, change to an existing directory, such as your home or project directory, and run `claude` again. When the directory was recreated under the same path, the shell still refers to the deleted one, so run `cd "$PWD"` first, or step out and back in.

## `ENOSPC ... mkdir`

On macOS and Linux, Claude Code makes a private directory named `claude-<uid>` when it starts, placing it under the system temp directory or under the `CLAUDE_CODE_TMPDIR` override. Failing to create it, or finding an entry there that fails the safety checks, ends the launch with a message on stderr and exit code 1.

Before v2.1.309, a full volume or a used-up disk quota produced only the operating system's text:

```text
ENOSPC: no space left on device, mkdir '/tmp/claude-501'
```

The newer message explains the problem:

```text
Claude Code's temporary directory /tmp/claude-501 could not be created: the volume holding /tmp is full (ENOSPC). Free space on that volume, or set CLAUDE_CODE_TMPDIR to a directory on another one, then try again.
```

Both wordings call for the same action: free space on that volume or move the temp location with `CLAUDE_CODE_TMPDIR`. If the message reads `your disk quota on the volume holding /tmp is used up (EDQUOT)`, delete your own unneeded files on that volume.